**Our Entra Conditional Access policies check the device. Is there a Claude Desktop gateway sign-in that can pass them, and does it work on every OS?**

Use the broker flow. In Claude Desktop on third-party (3P), setting `inferenceGatewayOidcAuthFlow` to `broker` runs sign-in through Web Account Manager on Windows or Company Portal on macOS, and it can satisfy Conditional Access device and token-protection policies. It does not work on Linux.

The flow needs Microsoft Entra ID, with this issuer in `inferenceGatewayOidc`:

```json
{
  "inferenceGatewayOidcAuthFlow": "broker",
  "inferenceGatewayOidc": {
    "clientId": "<client-id>",
    "issuer": "https://login.microsoftonline.com/{tenant-id}/v2.0"
  }
}
```

Add the broker's redirect URIs to the Entra application too. Both keys are deprecated in favor of `inferenceIdpAuthFlow` and `inferenceIdpOidc`, though they keep working with no end date set.